**Q: I cranked my eval runner's concurrency to the limit and it retries instantly on any failure. We share quota with another team, and whenever they're busy I get a pile of zeros. Should I drop to low concurrency?**

Fix the retries first. For hill-climbing a Claude-powered app on an eval, high concurrency is what you want: keep it maxed out up to the rate limit, since the loop can only move as fast as each pass finishes.

That advice carries a condition, which is that retries back off with jitter (randomized delays). Yours is a hot retry loop, and in a shared-quota environment the combination of maxed-out concurrency and hot retries converts someone else's burst into zero-scores in your eval. Add backoff with jitter, then keep concurrency up.